**Q: I retype the same prompts constantly, and someone mentioned that Claude Code added a feature early on for making your own / commands. How did that work, and when did it show up?**

The feature is called custom slash commands, and Claude Code 0.2.31 introduced it. From that release, Markdown files placed in `.claude/commands/` directories appeared as custom slash commands, and those commands inserted prompts into the conversation. Version 0.2.31 listed one other change, an MCP debug mode run with the `--mcp-debug` flag to get more information about MCP server errors.